**Fixing `the answer for <key> is no value the key can hold`**

`the answer for <key> is no value the key can hold` in the Claude Code debug log has two fixes, depending on whose value was refused. If your mod's `settings.read` hook returns something outside the key's schema, return a value that the key's settings reference entry allows. If your value already fits, another mod's `settings.read` hook supplied the bad one. Turn off the other mods one at a time and search each new log for the line.